**Rate limits on creating dreams in Managed Agents: what applies, and can I get more?**

While dreams are in research preview, dream creation falls under the default rate limits. A dream is the Claude Managed Agents job that asynchronously reads a memory store and past session transcripts and outputs a reorganized memory store. The limits concern the step where you create that job, which is `client.beta.dreams.create` in the Python SDK.

If the defaults are too low for your workload, the route to higher limits is contacting support at https://support.claude.com.